**Q: Before I scope an infrastructure-as-code project: how much organization management can actually be automated on Claude Platform on AWS, and with what credentials?**

Four groups of Admin API endpoints work on Claude Platform on AWS:

- workspaces
- external keys for customer-managed encryption keys (CMEK)
- telemetry destinations
- usage and cost analytics, which is in beta

Requests travel through Amazon's gateway and are signed with your AWS credentials. The credentials used for a Claude Console organization don't carry over: Admin API keys and OAuth tokens both fail to work on this platform. For usage and cost analytics, the IAM actions `ListAccountUsage` and `ListAccountCost` authorize the calls, and each request covers only the workspaces in its endpoint's region. Scope the project to those four groups, since the remaining Admin API endpoints aren't available there.